**With 200 cases, is a third slice useful?**

An eval of 200 cases for a Claude app falls in the large range, roughly 150 and up, where one more division becomes an option. It helps when the final score must come from cases that had no role in choosing the best round. Test then waits until iteration is over, and a separate group is scored each round to select the winner. That group is the validation slice. For most evals, the added bookkeeping is not worth taking on.